**Runbook corrections: four risk detection entries, before and after**

These edits fix an on-call runbook for a self-hosted Claude Managed Agents server. All four concern risk detection, which runs checks that review agent sessions.

**Entry 1.** *Before:* "On 'Failed', replace the inference credential."
*After:* "Failed" and "Last check didn't finish" can result from the server shutting down while a check ran. Click **Run check** or wait for the next check. If it fails a second time, search the log for `call failed` and read `status`, which is the inference provider's answer. Verify that the credential can call `claude-haiku-5-5` and that the provider's requirements are met.

**Entry 2.** *Before:* "If a check hangs, turn risk detection off and on."
*After:* That has no effect on a check left behind by a server crash. Such a check blocks new ones until it clears, 20 hours after it started. The log can show `waits for an open run` in the meantime.

**Entry 3.** *Before:* "Run `docker compose up` from any shell."
*After:* Use only a terminal with no `ANTHROPIC_`, `CMA_`, `SSL_CERT_`, or proxy variables set, and repeat the `COMPOSE_FILE` value or `-f` options that started the stack.

**Entry 4.** *Before:* "For `lacks privileges`, restart."
*After:* This startup log text, or `could not be checked`, means that the servers' database role needs privileges on the new tables. On Kubernetes, put the role's name in `migrate.grantTo` in the values file and apply the change. When running `cma-server migrate` yourself, set `CMA_STORE__MIGRATE_GRANT_TO` to the servers' role and run the command as the role that owns the tables. Restart the servers afterward.